**Going straight to Claude's final answer in PHP tool use**

If a PHP script doesn't need the intermediate messages from Claude's tool calls, there is no reason to write a `foreach` over the runner. The Anthropic PHP SDK's beta tool runner can hand back just the last message through `runUntilDone()`. Here `$client` is an `Anthropic\Client`, and `$getWeather` is an existing `BetaRunnableTool`.

```php
$runner = $client->beta->messages->toolRunner(
    maxTokens: 1024,
    messages: [['role' => 'user', 'content' => "What's the weather like in Paris?"]],
    model: Model::CLAUDE_OPUS_5_6,
    tools: [$getWeather],
);

$finalMessage = $runner->runUntilDone();
foreach ($finalMessage->content as $block) {
    if ($block->type === 'text') {
        echo $block->text, "\n";
    }
}
```